**Core Capabilities and Feature-Flagged Tools in the Atlan Plugin: A Comparison**

The Atlan data catalog plugin for Claude Code supplies 15 MCP tools, and they fall into two groups by availability.

| | Default tools | Feature-flagged tools |
|---|---|---|
| Number of tools | 12 | 3 |
| Availability | Enabled by default | Only via tenant feature flags |

**The feature-flagged group.** The marketplace listing names three additional tools: one for structured asset search, one for DSL-based querying, and one for SQL execution. Access to them depends on feature flags set for the Atlan tenant, so installing the plugin does not by itself make them usable.

**The core capabilities.** The listing presents the plugin's core capabilities separately from those three tools. Several of them concern governance and organization:

- Glossary management handles three kinds of object: glossaries, terms and categories.
- Data mesh operations handle two kinds of object: domains and data products.
- Data quality support covers creating rules, scheduling them and managing them.

The split matters when planning work. A team that intends to define glossary terms, organize data products by domain or schedule data quality rules is working within the core capabilities. A team that intends to execute SQL through the plugin, query with a DSL or run structured asset searches needs the corresponding tool to be available through its tenant's feature flags first.